A Claude Enterprise organization with more plugin marketplaces than fit in one Claude API response (20 items per page by default) reads them across several requests. Each response can include a token such as `page_MjAyNi0wOS0xNlQxNDowNTowOVo`, and the caller passes that token back to continue. On List Plugin Marketplaces (`GET /v1/organizations/plugin_marketplaces`), the token comes from the response field `next_page` and goes into the query parameter `page` of the subsequent call. Claude Platform (Claude Console) organizations and organizations with HIPAA readiness enabled do not have the Plugins API.